**Q: Totals are fine, but I'd like to watch how fast we're burning through Claude Code tokens over time. What query does that in Prometheus?**

Use PromQL's `rate` function on the Claude Code token counter. Kashyap Coimbatore Murali's Claude Code ROI guide, in the anthropics/claude-code-monitoring-guide repository, gives this query along with sample output:

```promql
# Rate of token consumption over time (requires multiple data points)
rate(claude_code_token_usage_tokens_total[5m])
{type="input"} 2.5
{type="output"} 6.2
{type="cacheRead"} 261.5
```

The query shows the rate of token consumption over time, using a `[5m]` window on `claude_code_token_usage_tokens_total`. One condition applies: it needs multiple data points to work, so a single exported data point is not enough. The guide's sample results are split by token type, with cacheRead at 261.5, output at 6.2 and input at 2.5.